**`ComponentManager`: instance methods**

`ComponentManager`, a TypeScript class in the UI state and components design of the claude-agent-sdk-demos email agent, has four methods for component instances, which are individual renders of a component. `registerInstance` registers one in chat, `getComponentData` returns its state plus config, `handleLifecycleEvent` handles lifecycle events, and `pruneOldInstances` prunes old instances.

```typescript
registerInstance(instance: ComponentInstance): void;
getComponentData(instanceId: string): Promise<ComponentData>;
handleLifecycleEvent(event: LifecycleEvent): Promise<void>;
pruneOldInstances(): void;
```